To make Claude Opus 5.5's reasoning look neat in a side panel, a code-review tool re-wraps the thinking text at 80 columns and saves that version as the conversation history. The next request to the Claude API fails with a 400 saying the block "cannot be modified."

This is `thinking_modified`, an error separate from preserved thinking's check on the conversation before a block. It is returned when a replayed `thinking` block's text differs from what the API returned, whether truncated, summarized or re-wrapped. Stores that trim or reformat thinking text are the usual cause. Thinking blocks must be stored and replayed byte for byte, with formatting applied only to a display copy, as in this Python:

```python
import textwrap

panel_text = textwrap.fill(block["thinking"], 80)  # display only
stored_blocks.append(block)                        # replayed unchanged
```